**Q: I'd love to show "Red" to users while my MCP server receives a hex code. What does each option look like, and can I attach extra fields to it?**

Use a titled enum, where every value carries a display name. In the meta-schema proposed by SEP-1330, the Model Context Protocol (MCP) proposal created on 2025-08-11, both `TitledSingleSelectEnumSchema` and `TitledMultiSelectEnumSchema` list options in an `anyOf` array. Each entry is an object with two required strings: `const`, the enum value, and `title`, its display name.

```json
{ "const": "#FF0000", "title": "Red" }
```

Extra fields are not permitted, because each entry sets `additionalProperties: false`. Leaving out either `const` or `title` also breaks the definition. SEP-1330 describes the design as accepted, and the current MCP specification is the authority on present requirements.